**A friend on Claude Platform on AWS says you must pick the EFS bucket twice on the Data retention page. We're on plain Claude Platform. Same for us?**

Your friend is right for their platform. On Claude Platform on AWS, you select the bucket under **Sealed Safety Data storage** and also under **Safety Case and Transcript storage**.

On Claude Platform, the second setting is optional. You can select your bucket there if it can receive Transcripts and Safety Cases. Leaving it empty has a consequence: your team gets Safety Cases only if your organization has access to the Safety Cases API.

You set both on the workspace's **Data retention** page in the Claude Console after selecting the **Enterprise Frontier Safeguards** card. They belong to customer-owned storage in Enterprise Frontier Safeguards (EFS, beta), where the data goes to a bucket in your own cloud account.